The clinical-trial-protocol-skill in the anthropics/life-sciences repository lists what is required before proceeding with a clinical study. Besides an FDA Pre-Submission meeting, the list has six items: biostatistician review and sample size validation; IRB review and approval; engagement of clinical experts and regulatory consultants; legal review of the protocol and informed consent; site investigator review and input; and sponsor completion of all [TBD] items in the protocol.